The `id` on each control entry in a Compliance API Security posture response is what makes omitted controls detectable, within limits. The response does not name the controls that it leaves out. Comparing the current `id` values with those from the same organization's earlier responses reveals a control that was listed before and is missing now. The comparison is blind to any control that no response has ever listed. Whichever way a control is missing, it must not be counted as Passed.